Unsent message drafts from the closed Claude Science desktop app can exist on a Mac as part of the window's page storage. This applies when the app opens in its own window. In that mode, the page storage is kept together with window settings and logs in `~/Library/Application Support/Claude Science`.